**Stepping through a Ruby tool runner by hand**

*Ruby SDK, beta tool runner. I want to pull one message, look at it, and decide whether to go on. No block-style iteration. Possible?*

Yes: use `#next_message`. On a runner created with `client.beta.messages.tool_runner` in the Anthropic Ruby SDK, it returns one message at a time, giving you manual, fine-grained control over the loop that executes tools and continues the conversation with Claude. Wrap the call in `loop` and break when it returns `nil`:

```ruby
loop do
  message = runner.next_message
  break if message.nil?
  # Process message and decide whether to continue
end
```

Your own logic goes after the `nil` check, where you can inspect the message and choose to keep going or stop.